# Near-miss review: the checkbox that never appeared

**Context.** Our organization runs on Claude Platform and uses Enterprise Frontier Safeguards (EFS). Harbor Freight Lines, a customer, holds its own Amazon S3 bucket, which we register against their user profile, the record Anthropic approved after we onboarded them.

**What happened.** Tomás opened the Claude Console's Data retention page with **Organization** selected and started **Connect storage** under **Storage destinations**. The dialog offered no checkbox labeled **Use this storage destination exclusively for one of your customers**. He considered finishing anyway and assigning the customer afterward, then asked the team channel first.

**Why finishing would have been wrong.** The user profile has to be set at the moment the bucket is connected, and there is no way to add it later. A bucket connected without one can receive other customers' data.

**What we did.** When that checkbox is missing, the procedure is to cancel the dialog and register through the Admin API call `POST /v1/organizations/external_storage`. Tomás canceled and used the Python SDK, authenticating with the credential for storage requests, which differs from the one used for onboarding calls:

```python
client = anthropic.Anthropic()

storage = client.beta.organization.external_storage.create(
    display_name="Harbor retention",
    user_profile_id="uprof_011CZkZCu8hGbp5mYRQgUmz9",
    provider_config={
        "type": "aws",
        "account_id": "444455556666",
        "bucket_name": "harbor-claude-retention",
        "region": "us-east-1",
    },
)

print(f"id: {storage.id}")
print(f"status: {storage.status.type}")
```

The two printed lines gave us the registration's ID and its status.

**Change to our runbook.** Whichever route is used, the operator names the customer's user profile before submitting: selected in the Console dialog, or passed as `user_profile_id` in the API request. An operator who can't find where to set it stops there.